`maintenance` is the ending of an IAM role that Anthropic uses in your Amazon S3 bucket for Enterprise Frontier Safeguards (beta) customer-owned storage. Under `slab/`, `media/`, and `slab-manifest/`, it reads objects, writes them, and adds delete markers. It lists those three prefixes plus `inventory/`, reads the inventory reports under `inventory/`, and reads the bucket's configuration. It can also list unfinished multipart uploads anywhere in the bucket. Its permissions on the bucket's KMS key are `kms:GenerateDataKey` and `kms:Decrypt`. Removing an object version is something this role never does.